**Putting a ceiling on the work Claude does in a GitHub workflow**

Runaway jobs, long chains of iterations, and many simultaneous runs can all drive up the cost of running Claude on GitHub, and each has its own control. A workflow-level timeout addresses the runaway job. GitHub's concurrency controls address parallel runs. For iterations, the Claude Code GitHub Action accepts the `--max-turns` flag through `claude_args`, the input that forwards CLI arguments to Claude Code:

```yaml
claude_args: "--max-turns 5"
```

That example limits a run to 5 conversation turns.